`auto-disabled: endpoint URL resolved to an invalid address` is a `disabled_reason` value for Managed Agents webhook endpoints. It is set when the endpoint's URL resolves to a non-public IP at connect time. The disable is immediate and does not wait for a sustained period of failures. Like the other auto-disable causes, it can be reversed from the Console, and events emitted while disabled are not replayed.